**Which status values can an MCP task have?**

*Writing a switch statement over task state for MCP SEP-1686. Full list, please?*

SEP-1686 (Tasks, created 2025-10-20) defines seven:

- `submitted`: received and queued for execution
- `working`: being processed
- `input_required`: waiting on additional input from the requestor, the party that sent the request
- `completed`: finished successfully, with results available
- `failed`: the task lifecycle itself hit an error
- `cancelled`: cancelled before completion
- `unknown`: fallback when the receiver cannot determine the actual state

Tasks begin in `submitted`. The last four are terminal and never change to another status. This list comes from the historical record of the experimental tasks feature in the `2025-11-25` Model Context Protocol specification, and changes made after finalization are not reflected, so consult the current specification for authoritative requirements.